**Q: I heard there's a report showing who spends what on Claude Code, but I can't find it anywhere in our Team plan's analytics. Where is it hiding?**

You're looking for the spend report in org analytics, available on Claude for Teams and Enterprise plans. It breaks estimated spend down by user and by model, refreshes daily, and can be exported as CSV.

The likely reason it's missing is that usage credits are off. On Team plans, and on seat-based Enterprise plans (the ones with Standard and Premium seats), the report tracks spending of usage credits, which let people continue past the plan's usage limit. It shows up only after an Owner enables usage credits, so ask an Owner of your organization to turn them on.